A key tied to one workspace of a Claude Console organization won't work for inviting users, creating workspaces or any other call under `/v1/organizations`. Those endpoints form the Admin API, and they need a different credential. A personal or service account key qualifies as long as it has no single-workspace scope. The other two options are an Admin API key and an OAuth token carrying the `org:admin` scope, both of which only an organization admin can create.